`UpdateSkill` governs both skill-version write routes on Claude Platform on AWS:

```text
POST /v1/skills/{id}/versions
DELETE /v1/skills/{id}/versions/{version}
```

Neither route maps to `CreateSkill` or `DeleteSkill`. A deny on `aws-external-anthropic:Create*` leaves version creation allowed, and a deny on `aws-external-anthropic:Delete*` leaves version deletion allowed. Blocking all write routes under `/v1/skills` requires an IAM policy that denies three actions: `CreateSkill`, `UpdateSkill` and `DeleteSkill`.